A cleanup script for the secrets that Claude uses from Slack has to sort them first. Those whose `read_only` value is `true` need to be deleted in claude.ai. All others can be removed permanently from code by ID, using this Python call for Claude Tag Bundle credentials:

```python
client.beta.organization.claude_tag.bundles.credentials.delete(
    "apc_01SvpyRQK3nN6eH9uhRA7n1q",
    bundle_id="capp_011CZkZjLP1cWxj5EtMmdgbq",
)
```

The `delete` method is in the Claude Tag API, which is a beta that only Claude Enterprise organizations can access.